# Decision guide: choosing how a Java application connects to MCP servers

Four questions settle most of the setup for a Model Context Protocol (MCP) client in Java.

**Which protocol version does the server accept?** The Java quickstart client uses MCP 2025-11-25, the version that the latest stable release of the MCP Java SDK supports. A server that accepts 2025-11-25 works with it. A server that accepts only 2026-07-28 does not.

**Do you want auto-configuration or hand-built clients?** The quickstart is a demo that relies on Spring AI MCP auto-configuration and boot starters. If you want to create sync or async MCP clients manually, the Java SDK Client documentation at `https://java.sdk.modelcontextprotocol.io/` covers that path.

**Which transport fits the server?** The Spring AI MCP client handles both `STDIO` and Streamable HTTP, and it supports several clients with different transport types. It also integrates with Spring AI's tool execution framework and takes care of client initialization and lifecycle management automatically. For a remote server, use Streamable HTTP and set a connection URL:

```properties
spring.ai.mcp.client.streamable-http.connections.server1.url=http://localhost:8080
```

**Is the application built on WebFlux?** The standard starter is `spring-ai-starter-mcp-client`. A WebFlux-based application can replace it with this one:

```xml
<dependency>
    <groupId>org.springframework.ai</groupId>
    <artifactId>spring-ai-starter-mcp-client-webflux</artifactId>
</dependency>
```

The WebFlux starter provides similar functionality, and its Streamable HTTP transport is implemented on WebFlux. It is recommended for production deployments.